Search indexes from before key setup are an exception to customer-managed encryption key (CMEK) coverage on Claude Enterprise. Content that was indexed before the organization's key took effect remains under Anthropic's key until it is updated or deleted, and revoking the organization's key doesn't lock it. Existing data written before the key takes effect is encrypted with Anthropic's key too.